**Glossary: three numbers that decide whether a Claude API eval is sharp enough**

When an eval compares prompts, models or configurations for an application built on the Claude API, three quantities are read side by side. They matter because soundness and usefulness are separate properties. An eval can satisfy every check on its tasks, harness, metrics and grader and still be unable to support a decision if it cannot resolve an effect of the size in question.

**Noise floor.** This is the half-width of the 95% confidence interval on the paired difference in the target metric. It is taken from the baseline run, using the number of cases (n) and the number of reps per case (R) that the run really had. A rep is one repeated run of a case. When the metric is a pass-rate, `1/sqrt(n·R)` gives a rough value. With 25 cases and 2 reps that is about ±14 points. With 100 cases and 2 reps it is about ±7 points.

**Headroom.** This is the eval's ceiling minus the baseline score, or the most that any change could add.

**Smallest improvement worth shipping.** This is the least gain for which the application's owner would actually release the change.

**How they combine.** The noise floor is compared with each of the other two numbers, and exceeding either one is enough to make the eval too noisy. For illustration, take a baseline pass-rate of 90% under a ceiling of 100%, so that headroom is 10 points. The 25-case, 2-rep eval fails here, since ±14 is wider than the whole remaining range. The 100-case version clears the headroom test at ±7, but it still fails for an owner who would ship on a 4-point gain.